`InvalidArgument: The number of rows or columns in the input array doesn't match the size or dimensions of the range` is the error that this Office JS code for an Excel section header produces:

```js
const hdr = ws.getRange("A7:H7");
hdr.merge();
hdr.values = [["MARKET DATA & KEY INPUTS"]];
```

Even after merging, Office JS treats the range as 1×8, so a 1×1 array does not fit. Setting `ws.getRange("A7").values = [["MARKET DATA & KEY INPUTS"]]` on the single top-left cell, and only then merging and formatting `A7:H7`, avoids it. This diagnosis and remedy are given in the dcf-model skill of Anthropic's financial-services repository.